A developer at a translation agency checks the Kubernetes install that links Claude to a terminology database and finds a chart version ending in "alpha". He'd like to reuse his values file with the latest release this afternoon, and he fears every translator will need a new address.

For MCP tunnels in Claude Enterprise, a `3.0.0-alpha` release of the chart uses different values and image names. He should contact his Anthropic account team for the steps before he creates a token or upgrades. On the tunnel's page, this starting point shows "Use connect tokens for this tunnel" or a **Beta token**, the same signs shown by a tunnel already upgraded from alpha.

His fear about addresses is unfounded, because the tunnel keeps its ID, domain, and connectors. The upgrade can cut long calls, however.